On Monday a stonemasonry firm's estimator filed three labeled chats under a new claude.ai project. By Tuesday the developer's costing script had wiped their stored codes, having read empty labels and found no event to explain it.

The Compliance API for Claude Enterprise returns `tags` as `{}` for any chat that is in a project. The field never holds the project's tags, and the chat's own tags come back once it moves out of the project. Watching the Activity Feed won't reveal the move through tag events either: moving a chat into or out of a project does not record a `claude_chat_tags_updated` activity.

The script should look at the chat's `project_id` before acting on an empty object. When `project_id` is set, `{}` says nothing about the chat's own labels, so the stored code stays in place.